**Changing a Managed Agents system prompt from Go**

*New to this. I created an agent in Go and now want it to always write tests. How do I edit its instructions?*

Call `client.Beta.Agents.Update` from Anthropic's Go SDK, where Claude Managed Agents lives under the `Beta` namespace. It takes a context, the agent's ID and a `BetaAgentUpdateParams` struct. Put the agent's version in `Version`, next to the field you are changing, which here is `System`:

```go
updatedAgent, err := client.Beta.Agents.Update(ctx, agent.ID, anthropic.BetaAgentUpdateParams{
    Version: anthropic.Int(agent.Version),
    System:  anthropic.String("You are a helpful coding agent. Always write tests."),
})
if err != nil {
    panic(err)
}
```

In this snippet `agent` is the value returned earlier by `client.Beta.Agents.New`. Because each version of an agent is immutable, the changed prompt lands in a new version.